**Task budgets and custom countdowns on Claude Sonnet 5.5**

Task budgets (in beta) add a countdown similar to the token or budget countdown a developer might insert after tool results. They haven't been seen to make Claude Sonnet 5.5 misread a real user message as prompt injection. A custom countdown can cause that misread, so it should be left out of interactive sessions in which users can type mid-turn. Should the misread appear anyway while a task budget is set, try running the session without the budget.